Asking once per distinct script or upload on a page is possible by storing approvals under member name, page URL and escaped input; a changed input or URL prompts again. Tabs lacking an `http` or `https` URL have no web origin and always prompt, while ungated members pass automatically. The `makeConfirm()` pattern for the TypeScript SDK's beta browser toolset does this, using your own `askUser()`.

```typescript
import type { BetaConfirmContext } from "@anthropic-ai/sdk/helpers/beta/toolsets";

const GATED = new Set(["javascript_exec", "file_upload"]);

const shown = (value: unknown): string =>
  JSON.stringify(value, null, 2).replace(
    /[^\n\x20-\x7e]/g,
    (match) => `\\u${match.charCodeAt(0).toString(16).padStart(4, "0")}`
  );

const makeConfirm = () => {
  const granted = new Set<string>();
  return async (ctx: BetaConfirmContext): Promise<boolean> => {
    const name = ctx.member;
    if (!GATED.has(name)) {
      return true;
    }
    const detail = shown(ctx.input);
    const page = ctx.tabURL;
    const where = page ? shown(page) : "a tab with no URL";
    const question = `Allow ${name} on ${where}?\n${detail}`;
    const scheme = page === undefined ? undefined : URL.parse(page)?.protocol;
    if (scheme !== "http:" && scheme !== "https:") {
      return askUser(question);
    }
    const key = `${name} ${page} ${detail}`;
    if (!granted.has(key) && (await askUser(question))) {
      granted.add(key);
    }
    return granted.has(key);
  };
};
```